"Hey, this is our flavor of PowerPoint. This is how we like it written." That kind of preference, rather than the basic ability to produce a slide deck, is what a skill gives an agent, according to Eric Liu. Liu, a product manager at Notion, holds that manner matters more than capability here. He offered the view to Anthropic while discussing skills for Notion's Claude agents, built on Claude Managed Agents.